Blocking is the step that makes Claude-driven entity resolution (merging different names for the same entity) work at scale. It groups candidate entities by cheap signals such as the same last name, overlapping tokens or embedding similarity, so Claude arbitrates only inside each small group. Feeding ten thousand PERSON entities into one prompt does not work. The resolution prompt in the Claude Cookbook knowledge graph guide, run on `claude-sonnet-5-5`, works unchanged on blocks of 50–100.